A music-theory practice app normally lets the server hold each lesson's conversation. For lessons where that has been ruled out, the developer needs a plain path and wonders how much of the special request to strip away.

Those lessons began on message threads (beta) on Claude's Messages API. Hand-written code abandons a thread after `thread_unsupported_request`, or after `thread_not_found` directly following a replay (a full resend in a new thread). The fallback request drops both `thread` and the `message-threads-2026-08-12` beta, and carries `system` and the whole conversation on every turn. In the Python SDK:

```python
SYSTEM = "You teach music theory."
# history: your copy of earlier turns; new_messages: this turn's messages
reply = client.beta.messages.create(
    model="claude-opus-5-6", max_tokens=16000, cache_control={"type": "ephemeral"},
    system=SYSTEM,
    messages=history + new_messages,
)
```

Sending only `new_messages` here would lose the lesson, since no thread supplies the earlier turns.